**Thomson Reuters, CoCounsel and the distribution of expertise**

Thomson Reuters is a large North American company that Anthropic's customer case study places in the legal industry. Its AI platform, CoCounsel, helps legal and tax professionals synthesize expert knowledge and deliver comprehensive advice to clients. As part of its strategy for powering CoCounsel, the company uses Claude in Amazon Bedrock, the AWS service through which it runs Claude models.

The company started from the knowledge it already held: the expertise of 3,000+ subject matter experts and over 150 years of authoritative content. It needed an AI solution that would make this material more accessible to users while meeting strict requirements for accuracy and reliability.

Joel Hron, CTO at Thomson Reuters, described how people and technology share the work. "We combine real expert human knowledge with advanced technology," he said. Experts across many domains generate the content and workflows, and in Hron's words, "AI is a tool to facilitate the distribution of that expertise through our software."

The technical design reflects that arrangement. With Claude, Thomson Reuters built a comprehensive Retrieval-Augmented Generation (RAG) architecture for tax and legal analysis. In RAG, relevant documents are retrieved and supplied to a model so that its answer can draw on them. According to the case study, complex contracts and tax documents are processed on AWS Global Cloud Infrastructure, and accuracy is maintained through expert validation. Human specialists therefore appear at two points: they produce the knowledge that Claude-powered features deliver, and expert validation keeps the results accurate.